Preparing for a call, reviewing a pipeline, attributing results to campaigns and seeing an account in full are the four uses put forward for one customer relationship management integration in the Claude marketplace. Its listing also characterizes it as permission-aware, real-time and secure, which are the listing's own claims. The integration in question is HubSpot for Claude, at claude.com/marketplace/plugins/hubspot.